When a batch job on Azure is retired but an inference worker in the same Microsoft Entra tenant must keep calling the Claude API, you need to withdraw access from the job alone. A single Workload Identity Federation rule that covers both managed identities makes this awkward, since disabling it stops the worker too. Plan for selective revocation when you first configure Anthropic's side: create one federation rule for each managed identity instead of grouping identities under a common rule.